Notes about which Slack channel belongs to which job site live in a solar installer's spreadsheet, and the only identifier column holds values that begin with `slch_`. One row now fails with `404`, and nothing in it says which channel it described.

Those values come from the Claude Tag API, a beta for Claude Enterprise organizations only, and they can change. A channel's `slch_` ID or a workspace's `slws_` ID is retired when the record is removed and set up again, and a channel's record can also be replaced in claude.ai. Records should therefore be keyed by Slack's own IDs.

A channel object's `slack` field holds Slack's `workspace_id` and `channel_id`, so the spreadsheet should store both. To recover the current ID later, call List Slack Channels with `slack_workspace_id` (required) and `slack_channel_id`. One item means the channel is set up; an empty list means it isn't set up under those IDs.